**Q: I read that Claude hides its thinking text unless you ask for it. Why is Claude Opus 4.6 sending me paragraphs of it?**

That rule depends on the model. Four models default `thinking.display` to `"summarized"`: Claude Opus 4.6, Claude Sonnet 4.6, Claude Opus 4.5 and Claude Haiku 4.5. With thinking on, their thinking blocks hold summary text until you say otherwise. Set `display` to `"omitted"` to get empty blocks:

```json
{"thinking": {"type": "adaptive", "display": "omitted"}}
```

That works for Opus 4.6 and Sonnet 4.6. Opus 4.5 and Haiku 4.5 reject `"adaptive"`, so put `display` next to `"type": "enabled"` and `budget_tokens` there. Hiding the text changes neither what Claude generates nor what you're billed.